The macOS environment variables reference in the Video SDK skill of the partner-built Zoom plugin, kept in the GitHub repository anthropics/knowledge-work-plugins, lists five variables for a macOS Zoom Video SDK app. It marks three of them as required and two as set at runtime.

Required:

```
ZOOM_VIDEO_SDK_KEY
ZOOM_VIDEO_SDK_SECRET
VIDEO_SDK_TOKEN_ENDPOINT
```

Runtime:

```
VIDEO_SDK_SESSION_NAME
VIDEO_SDK_USER_NAME
```

The requirement on `ZOOM_VIDEO_SDK_SECRET` carries a condition: its entry reads "Yes (server only)". For every variable, the reference also says what it is used for and where its value is found.